The manager of a security operations team worries that automating alert handling will leave her analysts with unexplained verdicts and rules that change without approval. Vega's Claude customer case study describes how its detection skills, an open standard for codifying engineers' expertise, operate when a detection fires.

Triage skills decide whether the alert escalates to an incident, and the reasoning is attached. Investigation skills analyze the incident before a human looks: they form a hypothesis, gather evidence and draft an explainable conclusion with recommended next actions. Optimization skills write approved verdicts back into the detection so that it fires sharper next time.

On the question of control, engineers sign off on every change. The judgment stays theirs, while the repetitive work finishes before they arrive.